**Q: How does Anthropic's privacy-legal plugin think about what a PIA even is?**

The `pia-generation` skill, part of the privacy-legal plugin in the anthropics/claude-for-legal repository, puts it this way: "A PIA is a conversation with the product team, captured." In the skill's framing, a Privacy Impact Assessment (PIA) asks five things: what data, why, how long, who sees it, and what could go wrong. The skill's stated purpose is to structure that conversation and then write the output in the team's own format, the one learned from the seed PIA that the plugin reads during its cold-start interview.